**`compact_20260112` and `compaction` are two different things**

`compact_20260112` is the edit that performs compaction at a token threshold, and the Claude Messages API supports it together with async tools. It should not be confused with the `compaction` request parameter, which performs compaction on demand and isn't available with async tools. Once `messages` holds a running result (one sent while a call is still in progress) or a late result (one delivered afterward), setting `compaction` produces a 400 error. The error persists even after every async call has ended.